**"Never edit sent turns" versus our nightly redaction job: which wins?**

*We're making a Claude harness append-only so thinking blocks stay valid. A job also masks secrets in stored transcripts every night.*

Treat one-off removal and routine redaction differently. Removing a secret, personal data you must delete or injected text from history is deliberate. It costs the `thinking` and `redacted_thinking` blocks that follow, which you delete because they can repeat the text. Don't revert such a removal to get the thinking back, as safety and privacy come first.

A job that routinely rewrites turns already sent is worth changing. Have it redact before the first send, so that the masked version is the one Claude saw and later requests carry the same history.